A developer is building an internal dashboard that should show whether each run uses one agent alone or can bring in helpers. His first version guessed from the agent's name and was often wrong.

The Managed Agents session object that `POST /v1/sessions` returns in the Claude API (beta) states this in `agent.multiagent`, and his code needs three branches:

- Null means that the agent is single-threaded.
- `type: "coordinator"` has an `agents` array with full definitions of the agents that the coordinator may spawn as session threads. The array can also hold `type: "advisor"` entries, each naming a model that the primary thread may consult mid-turn.
- `type: "multiagent_20261001"` has three members: `advisor` (whether an advisor model can be consulted), `subagents` (whether the agent can spawn session threads) and `workflows` (whether it can start workflow runs).